**New document or existing one: two procedures, one opening question**

Fresh content gets built from scratch with the docx-js library and exported to .docx. An existing document takes another route: it is unpacked, its XML is modified directly, each change is validated, and it is repacked when complete. An Agent Skill on Claude Platform can cover both by having Claude identify the modification type before anything else. If the branches swell into many complicated steps, the author can consider giving them their own files, with Claude told which to read for the current task. This decide-then-branch design is the conditional workflow pattern.